The sole backend developer for a ticketing startup has a list for the week: one receipt per purchase, a reminder to all attendees at once, a way to accept replies, and a record of which messages arrived. Her company sends mail through Resend. In the Claude plugin marketplace, the Resend plugin has a skill simply named `resend`, meant for working with the Resend email API. Its description covers sending transactional emails, either single or batch, which fits the receipts and the reminders. It covers receiving inbound emails via webhooks, which fits the replies, and tracking delivery events, which fits the record of arrivals. Managing email templates and managing domains are also listed. She gets the skill by adding the Resend plugin with the "Add to Claude" button on its listing.